Four admins at a car-parts marketplace can edit which networks may reach the company's Claude organization. They track their edits in a shared wiki page that nobody remembers to update, and the page no longer matches the real list.

A hand-kept log can be replaced if the organization sets up the Compliance API. Its Activity Feed records changes to the IP allowlist, the beta setting that permits covered requests only from listed IP ranges, so the team can audit those changes. The condition matters: this record depends on the Compliance API being set up for the organization.

The record is especially useful when **Allow admins to access this settings page from any IP address** is selected in the Claude Console (or the owners' version in claude.ai), since an attacker with a compromised admin or owner session could then change the list remotely.